Conversations in a legal-research product are saved overnight and resumed by a different worker process. The first worker brought in an Anthropic-defined server tool mid-conversation and attached that tool's beta header. The resuming worker sends only `inline-tools-2026-09-15`.

That isn't sufficient on Claude Platform's Messages API. The `inline-tools-2026-09-15` beta header permits defining a tool by value, meaning a `tool_definition` inside a system message's `tool_addition` block. Dated tool types keep their own beta headers, though. When a server tool defined this way requires one, every later request in the conversation has to send it, not just the request that introduced the tool.

The product can store the header list with the conversation. In the Python SDK:

```python
response = client.beta.messages.create(
    model="claude-opus-5-6",
    max_tokens=1024,
    # saved_tool_betas: headers required by server tools defined so far
    betas=["inline-tools-2026-09-15", *saved_tool_betas],
    tools=tools,
    messages=messages,
)
```